**Running Claude apps gateway on Graviton or x86 Fargate**

Running Claude apps gateway on ARM64 (Graviton) Fargate takes three aligned choices: the `linux-arm64` binary, a `linux/arm64` image build, and `cpuArchitecture` set to `ARM64` in the ECS task definition.

```json
"runtimePlatform": { "cpuArchitecture": "ARM64", "operatingSystemFamily": "LINUX" }
```

Image and task definition must agree on the platform. The example AWS deployment, a sample rather than a supported production setup, targets `X86_64`, so it places the `linux-x64` glibc binary at `./claude` in the build context and builds with `docker build --platform=linux/amd64`.